`data.id` on a `deployment_run` webhook event in Claude Managed Agents (beta) holds the ID of a deployment run, the record of one trigger attempt by a scheduled deployment. Passing that value to `GET /v1/deployment_runs/{deployment_run_id}` fetches the run. Such events belong to the Deployment run events group, which reports the outcome of each scheduled run. A second group, Deployment events, reports lifecycle changes to the deployment itself.